The Zoom Video SDK for Web quick start has six steps: create the client, initialize the SDK, join the session, get the media stream, start video and audio, and attach the video to the DOM. `ZoomVideo.createClient()` yields a singleton, so it returns the same instance each time.

```javascript
import ZoomVideo from '@zoom/videosdk';

const client = ZoomVideo.createClient();
await client.init('en-US', 'Global', { patchJsMedia: true });
await client.join(topic, signature, userName, password);
const stream = client.getMediaStream();
await stream.startVideo();
await stream.startAudio();
const videoElement = await stream.attachVideo(userId, VideoQuality.Video_360P);
document.getElementById('video-container').appendChild(videoElement);
```